Tomasz is buying cheese at a market abroad and wants to chat with the vendor, whose hands are busy wrapping orders. He expects that one of them will have to press a button every time the speaker changes, which would be awkward across a counter.

With live translation in the Claude mobile app, that isn't necessary. After Tomasz tells the vendor that AI is translating and that the text will be saved in his chats, he taps "Start." Each of them then sees a short notice, in their own language, that Claude is an AI translating the conversation. From there they simply take turns speaking, with nothing to tap between turns.

The feature is in beta for Pro, Max, and Ultra plans, and it runs in Claude for iOS (iPhone only) and Claude for Android.